**Q: Our Claude Enterprise org has the HIPAA configuration applied. If a Claude Code or Cowork feature still works for me, that means it's fine for PHI, right?**

No. Availability and coverage are two separate questions. Availability tells you whether members can use a feature at all. Coverage tells you whether your Business Associate Agreement (BAA) with Anthropic applies to it. A feature can be available and still not be covered.

The HIPAA configuration is the organization setting that brings Claude Code (local mode) and Cowork (local mode) under the BAA, but it doesn't switch off every uncovered feature. The Claude Code extension for VS Code, for example, works and isn't covered. Check both points for each feature, and process protected health information (PHI) only with a feature marked "Covered".